**Q: We've just set up a Claude Team plan. I assumed all artifact sharing outside the company is blocked until I enable it. Is that right?**

Only partly. On Team and Enterprise plans, an owner controls whether users may share artifacts beyond the organization, but the two relevant settings have different starting states on Team plans.

Email invitations outside your organization are on from the start, so users can invite outsiders by address (a beta feature). External sharing, which makes "Anyone with the link" available, begins turned off. There's one exception: if you created your Team by upgrading a Pro, Max, or Ultra account in place, the off-by-default rule for External sharing doesn't apply, so check that setting yourself.